Your users' own IAM policies are where read access to a Claude Enterprise Frontier Safeguards (EFS) S3 bucket is granted. Allow `s3:GetObject` under `transcripts/`, `review-cases/`, `review-responses/`, `review-summaries/` and `review-notices/`. Add `s3:ListBucket`, restricted to those folders with an `s3:prefix` condition, and `kms:Decrypt` on the bucket's KMS key. For earlier versions of a file, add `s3:GetObjectVersion` and `s3:ListBucketVersions` under identical limits. Grant nothing in S3 on any other folder: retained data is encrypted with that same key.